A tool on a Model Context Protocol (MCP) server, specification version 2026-07-28, has five kinds of unstructured item that it can place in a result's `content` field. Words go out as `"type": "text"`, a picture as `"type": "image"` and a sound recording as `"type": "audio"`. A URI that points the client to a resource uses `"type": "resource_link"`, while a resource embedded in the result itself uses the shorter value `"type": "resource"`.

```json
{
  "type": "audio",
  "data": "base64-encoded-audio-data",
  "mimeType": "audio/wav"
}
```